**Q: A colleague said the ai-governance-legal onboarding is blunt about gaps, and that it treats having no model inventory as the top priority. True?**

Your colleague has it right. The cold-start-interview skill in the anthropics/claude-for-legal repository tells Claude to call out explicitly what is missing and what risk that creates, adding "Don't soften it." A model inventory is a register of the AI your organization is running. If you have none, the skill's wording is "That's the first thing to fix." It gives two reasons: without the register, a team can't do a systematic impact assessment review, and it can't respond quickly to an incident.